The accuracy and authority statement is the sixth element that the ip-legal takedown skill (anthropics/claude-for-legal) puts into a DMCA takedown notice. The skill adapts it from the statute as follows: "I swear, under penalty of perjury, that the information in this notification is accurate and that I am the copyright owner, or am authorized to act on behalf of the owner, of an exclusive right that is allegedly infringed." The wording covers either an owner or someone acting for the owner.